`/ip-legal:clearance`, a trademark triage skill in the ip-legal plugin of Anthropic's claude-for-legal repository, does not decide whether a seemingly minor earlier mark can be disregarded. When it finds similar marks and the senior (prior) mark is weak, old, in a different class or abandoned, the skill flags the question for attorney review. Its instructions say that "the triage will not make this call."